The media socket keep-alive timeout in Zoom Realtime Media Streams (RTMS) was raised from 35 to 65 seconds by the March 2026 protocol changes, according to the zoom-rtms skill in the partner-built Zoom plugin of anthropics/knowledge-work-plugins. The signaling socket's tolerance remains around 60 seconds. The skill adds a warning alongside these figures: RTMS does not auto-reconnect, which makes reconnection the developer's job.